Before letting software change a live system, Deepak, a database administrator, asks one thing: what stops it from writing a nonsensical connection setting into a file?

Recipe 03 of the Claude Agent SDK cookbook, "The Site Reliability Agent" in anthropics/claude-cookbooks, shows both the write access and the guard around it. Its read-write remediation lets the agent edit configuration files, restart Docker services and verify that a fix worked. Those write operations are validated by safety hooks of the PreToolUse kind. The recipe names two sorts of validation: pool size ranges and config sanity checks.

For Deepak's worry, the pool size range check is the one to read first. The notebook is `03_The_site_reliability_agent.ipynb`, and the companion code sits in `site_reliability_agent/` under `claude_agent_sdk`.